`client.beta.organization.external_storage.retrieve` is the Python SDK method that gets an External Storage through the Admin API. An External Storage is Anthropic's record of your customer-owned bucket for Enterprise Frontier Safeguards (EFS, in beta on Claude Platform), not the bucket itself. Pass its ID, then read `status.type` on the result to see the bucket's status.

```python
client = anthropic.Anthropic()

storage = client.beta.organization.external_storage.retrieve(
    "estrg_01SDCCSbTxrXDpWc1phhtcfK"
)

print(f"status: {storage.status.type}")
```